To decide whether a batch of wind-turbine maintenance reports is done, an energy operator's script reads one value: whether the session is busy or quiet. It once called a half-finished batch complete.

In Claude Managed Agents (beta), session status depends on the state of the open dynamic workflow runs, the multi-thread jobs that the agent starts. A running run keeps the session at `running` even in moments when none of its threads is working. The only `session.status_idle` that can arrive then carries `requires_action`, meaning that no thread works and one waits on the client.

An idle run doesn't hold the session. When every open run is idle, at the budget (`budget_reached`) or after an interrupt, the session can report `idle` with the runs still open. The script should follow each run's `workflow_run.status_ended` to learn that it ended.